**Q: Can I just drop a sample into my Claude prompt without announcing it, or should I introduce it somehow?**

Introduce it. Being explicit about what you are showing is a best practice for examples in Claude prompts. A short lead-in such as "Here is an example input with an ideal response" does the job. Combined with XML tags that mark the input and the desired output, the result looks like this:

```
Here is an example input with an ideal response

<sample_input>
Great game tonight!
</sample_input>
<ideal_output>
Positive
</ideal_output>
```

The introductory line states what the block is, and the tags identify what each part represents.